**`anthropic-beta` and `anthropic-version` on Stream Events**

`anthropic-beta: managed-agents-2026-04-01` is the beta header, and `anthropic-version: 2026-10-21` the version header, in the example requests for the Managed Agents Stream Events endpoint, `GET /v1/sessions/{session_id}/events/stream`. That endpoint streams a session's events as server-sent events. Both values are identical across the examples for the Claude API, Claude Platform on AWS and Google Cloud (Anthropic managed).

```bash
-H 'anthropic-version: 2026-10-21' \
-H 'anthropic-beta: managed-agents-2026-04-01'
```